`ssh -V`, run in PowerShell, prints the version of the SSH client on a Windows computer:

```powershell
ssh -V
```

For Claude Desktop to connect through Microsoft's OpenSSH client, the output has to include `OpenSSH_for_Windows_` and a version of 9.4 or later. Any other output means that the client needs to be installed or updated first.